**Code review: history handling in a Claude API tool loop with thinking (Python)**

The agent under review checks inventory with tools and is meant to reason between tool calls and hold on to that reasoning across turns. Thinking, Claude's reasoning before it answers, is turned on. Here `content` is the response's content as plain dictionaries, and the change filters it before saving:

```python
kept = [b for b in content if b["type"] not in ("thinking", "redacted_thinking")]
messages.append({"role": "assistant", "content": kept})
```

**Comment 1: the filter removes what the loop should return.** A response can hold two kinds of thinking block, `thinking` and `redacted_thinking`, and this line discards both. In a tool-use loop the application sends thinking blocks back, and an agent that should keep its reasoning needs them in the history. Append the turn as it came:

```python
messages.append({"role": "assistant", "content": content})
```

**Comment 2: don't rebuild blocks later.** A thinking block can't be written by hand. Reconstructing one without its signature fails with `thinking.signature: Field required`, and placing one in a `user` message fails because thinking blocks may only be in `assistant` messages. Both are 400 errors.

**Comment 3: leave retention to the model's rules.** Claude models differ in which earlier thinking blocks they keep. Check the behavior of the model this agent uses, and keep sending each assistant turn back unchanged.

**Comment 4: review the other tool rules.** Changes during a turn, tool choice, and the places where thinking shows up each have their own rules when thinking and tools are combined. Any later edit touching those areas needs a check against them.